**Case study: grading listing photos against a long style guide**

A marketplace checks every uploaded photo against a lengthy style guide, using Claude Opus 5.6 through the Claude API's TypeScript SDK. The guide is the same on each call, while the photo is new each time and already has a web address. Two features combine here: vision, for the photo, and prompt caching, which lets repeated requests reuse the guide.

```typescript
import Anthropic from "@anthropic-ai/sdk";

const client = new Anthropic();

async function gradePhoto(styleGuide: string, photoUrl: string) {
  return client.messages.create({
    model: "claude-opus-5-6",
    max_tokens: 16000,
    system: [
      {
        type: "text",
        text: styleGuide,
        cache_control: { type: "ephemeral", ttl: "1h" },
      },
    ],
    messages: [
      {
        role: "user",
        content: [
          { type: "image", source: { type: "url", url: photoUrl } },
          { type: "text", text: "Does this photo follow the style guide?" },
        ],
      },
    ],
  });
}
```

**The photo.** Since each image is hosted, the image block uses a URL source, `{ type: "url", url: photoUrl }`, and nothing is read from disk or encoded. The text block with the question comes right after it in the same `content` array.

**The guide.** The team wants the guide, specifically, to be the cached block, so it uses manual cache control. `system` is passed as an array of text blocks, and the `cache_control` marker sits on the block holding the guide.

**The lifetime.** Uploads arrive roughly every twenty minutes. With `{ type: "ephemeral" }` alone, the entry's time-to-live (TTL) would be the default of 5 minutes, shorter than the usual gap. Setting `ttl: "1h"` on the block keeps the entry for an hour.

Callers must pass a byte-identical `styleGuide` each time, because the cache matches on the exact prefix.